**Q: A colleague told me Fastmail's Claude integration has a separate search tool for org contacts, on top of the normal contact search. Did she get that right?**

She did. The Fastmail MCP server in the Claude marketplace lists two contact search tools, `search_contacts` and `search_org_contacts`. Its other contact tools are `create_contact` and `delete_contact`, for four in total. MCP is an open standard for how AI clients talk to external data and tools, and Fastmail says Claude, once pointed at its server, works on the user's real Fastmail account. Fastmail's sample contacts request is "find my dentist's address in my contacts".